A routine in Claude Code on the web (the service at claude.ai/code that runs Claude Code sessions on Anthropic-managed cloud infrastructure) is a saved configuration. It bundles three things: a prompt, one or more repositories, and connectors. The bundle is packaged to run unattended, and it can be started in three ways: on a schedule, in response to GitHub events, or by a call over HTTP.